# How to Make a First Call to List Compliance Groups with curl

These steps retrieve groups from the Claude API's List Compliance Groups endpoint in a shell.

**1. Put the key in an environment variable.** Store your compliance API key in `ANTHROPIC_COMPLIANCE_API_KEY`. The request below sends it as a Bearer token in the `Authorization` header.

**2. Send the basic request.** The method is `GET` and the path is `/v1/compliance/groups` on `https://api.anthropic.com`:

```bash
curl https://api.anthropic.com/v1/compliance/groups \
    -H 'anthropic-version: 2026-10-21' \
    -H "Authorization: Bearer $ANTHROPIC_COMPLIANCE_API_KEY"
```

Keep the `anthropic-version` line, because that header is required. The endpoint also defines an `x-api-key` header, but it is optional, and this command does not use it.

**3. Narrow the list by name.** To filter groups by how their names begin, add the optional `name_prefix` query parameter. It is a string, and when you omit it, its value is the empty string (`""`).

**4. Choose how many results to allow.** The optional `limit` parameter caps the number of results. Its range runs from 1 to 1000, and a request without it uses 500.

The following command combines steps 3 and 4 and asks for at most 50 groups with the name prefix `Engineering`:

```bash
curl 'https://api.anthropic.com/v1/compliance/groups?name_prefix=Engineering&limit=50' \
    -H 'anthropic-version: 2026-10-21' \
    -H "Authorization: Bearer $ANTHROPIC_COMPLIANCE_API_KEY"
```

Quote the URL as shown, since an unquoted `&` would be interpreted by the shell.